Crossing 100,000 prompt tokens changes what an asynchronous Claude Haiku 5.5 request costs. Above that threshold, the rate is $0.25 per million input tokens and $1.25 per million output tokens. At or below it, the rate is $0.05 for input and $0.25 for output. These are the Batch API prices for Claude Haiku 5.5, a model priced by prompt length, so both input and output rates depend on the size of the prompt.